**Troubleshooting: Claude's Legal Memo Does Not Fit Its Audience**

These entries apply when Claude has analyzed discovery documents and written a memo whose tone, look or length is wrong for the intended reader.

**The memo reads too casually.**
Claude's output may fall back on more casual formatting when the prompt gives no direction about form. Ask explicitly for a "professional legal memo with clear sections." That wording prompts suitable formality, proper section headings and citation style.

**The document is headed to a court or a client and does not match the firm's standards.**
Two remedies are available for court filings and client deliverables. You can tell Claude the level of formality you need, or you can provide template documents from your law firm.

**The content is right but the visual presentation is plain.**
Styling can be written into the prompt. Request elegant typography, tight spacing and muted color in place of Claude's default styling, and mention that the formatting should be suitable for sharing with co-counsel.

**The analysis is too long for firm leadership.**
Claude can condense and reformat its findings. A follow-up such as this one produces a short version:

> Condense this analysis into a one-page memo for our managing partner. Focus on: the three biggest problems with their case, our strongest evidence, and recommended next steps. Make it scannable.

Before the reformatted text goes into a brief or client communication, check the citations, dates and quotes that it contains against the original documents.